**An astronomy club's results page lists the members' own photos**

Club members upload telescope images, and an agent on a self-hosted Claude Managed Agents server writes observation summaries. The results page shows a download link for every file in the session, and the links beside the original photos don't work.

With the Files API, in preview on self-hosted servers, a session's file list includes the client's own uploads, and uploads can't be downloaded. The `downloadable` field tells them apart. In the Python SDK, `scope_id` takes the session ID:

```python
client = Anthropic()
session_id = os.environ["SESSION_ID"]
betas = ["managed-agents-2026-04-01", "self-hosted-files-2026-12-09"]

for file in client.beta.files.list(scope_id=session_id, betas=betas):
    if file.downloadable:
        print(file.filename, file.id)
```

Only files that pass the check get a link. A session can go idle before its outputs are stored, so the page should list files after the `session.files_synced` event, or after a time-limited wait for it.